# From Basic RAG to Summary Indexing

Retrieval Augmented Generation (RAG) lets Claude answer questions from a knowledge base such as internal documents or support content. The Claude Cookbook RAG guide, published July 2, 2024, builds such a system in Python over the Claude documentation and improves it in levels.

Level 1, Basic RAG, sets the baseline. On a 100-question evaluation it recorded these results:

| Metric | Basic RAG |
|---|---|
| Average precision | 0.4283 |
| Average recall | 0.6592 |
| Average Mean Reciprocal Rank (MRR) | 0.7367 |
| Average F1 | 0.5193 |
| End-to-end accuracy | 0.71 |

Claude 3 Haiku generated the answers in that run and Claude 3.5 Sonnet judged them. A re-run on current models should be expected to produce different absolute values.

Level 2 changes what gets embedded. Basic RAG embeds chunks, the pieces into which the documents are split, directly. Summary indexing first has Claude write a concise summary of every chunk, and then uses that summary alongside the original content when the embedding is created. The summary supplements the chunk and does not replace it.

In practice, three parts are joined into one text per chunk: the heading, the original text and the summary. The Voyage AI API embeds that combined text, and the vector database stores the resulting embeddings together with the full metadata, summaries included.

The intent is to capture the essence of each chunk and to supply more context during both embedding and retrieval, so that the embeddings are more informative. The guide presents the benefit as potential: the system may become better at matching the most relevant documents to a user's query. The Basic RAG numbers above are the reference against which that improvement is measured.